When a company should no longer be served under Anthropic's Enterprise Frontier Safeguards (EFS), the platform that provides EFS to it needs a way to stop. The platform can take that customer's traffic and move it off EFS, which is one of the available actions for ending EFS for a customer. Anthropic's withdrawal of approval is one trigger: a workspace with EFS turned on can start refusing the company's requests, and an approval status of `rejected` on the user profile tells the platform to make the move. Customers on zero data retention (ZDR) in place of EFS have separate stopping rules.